**Q: Our device study was judged non-significant risk. Am I right that the justification goes in Study Intervention Description if we follow the FDA Clinical Protocol Template in anthropics/healthcare?**

That's correct. The template, an asset of the clinical-trial-protocol skill in Anthropic's anthropics/healthcare repository, addresses this case in Section 6.1.1, Study Intervention Description. Its instruction applies when a device study is being conducted under an Investigational Device Exemption (IDE) and is determined to be non-significant risk, such that only abbreviated IDE requirements apply. Under those conditions, the writer is told to "provide justification here," meaning in 6.1.1 alongside the description of the study intervention and control product.